**Choosing local credentials so that replies stream**

Seeing a reply stream token by token requires an organization that has the 2026-07-01 Managed Agents update, since token previews arrived with it. With such an organization, the Chat SDK × Claude Managed Agents quickstart can be authenticated on a developer's machine in either of two ways. One puts a key in `.env` under `ANTHROPIC_API_KEY`. The other omits the key and relies on the SDK finding CLI credentials, which are created by a single run of `ant auth login`.